Translating a novel chapter by chapter, an agent on Claude Haiku 4.5 fetches text and saves drafts through tools. Its builder worries that it will dwell on the early chapters and have no room left to finish the last one cleanly.

Claude Haiku 4.5 has context awareness, which addresses this worry. The context window is all the text a model can reference while responding, including the response itself. A context-aware model tracks how much of that window remains throughout a conversation, so it can manage a long task against the real remaining space rather than a guess.

Only Claude Haiku 4.5 and Claude Sonnet 4.5 have this ability, each with a 200k-token window, and the Claude API supplies it with nothing to enable. Claude Sonnet 4.5 is retired on Anthropic-operated platforms. For any other model, an explicit budget comes from task budgets, a beta feature that requires a supporting model.